A data analyst named Wei has a Python agent that generates report files. Before each file is written, he wants to print where it is going. His function does get called, but he doesn't know which part of the incoming data holds the path.

The function is a `PreToolUse` hook callback in the Python Claude Agent SDK, which means it runs before a tool call. Its first argument, `input_data`, carries the details. The tool's arguments are in `input_data["tool_input"]`, and the name of the event is in `input_data["hook_event_name"]`:

```python
async def show_path(input_data, tool_use_id, context):
    file_path = input_data["tool_input"].get("file_path", "")
    event = input_data["hook_event_name"]
    print(event, file_path)
    return {}
```

Using `.get("file_path", "")` gives Wei an empty string when the key is absent. He would also use `input_data["hook_event_name"]` to fill in `hookEventName` if he later returns a decision that blocks the call.